**`display_width_px` and the other fields dropped by the computer use toolset**

`display_width_px` belonged to the `tools` entry of Claude's earlier computer use versions. The `computer_toolset_20260801` toolset rejects it, and likewise rejects `name`, `display_height_px`, `display_number` and `enable_zoom`. A migration on the Claude API therefore deletes all five and sets `type` to the toolset's identifier. The request header changes in the same step: `anthropic-beta: computer-use-2025-11-24` or `anthropic-beta: computer-use-2025-01-24`, whichever the integration was sending, is dropped. The smallest resulting entry looks like this:

```json
{"type": "computer_toolset_20260801"}
```